# Test plan: checking a Claude Code mod theme by eye and ear

An accepted `$.theme.set` call from a Claude Code mod doesn't prove that the theme appears in the Claude Desktop app's Code tab. Message styles and theme sound both need Claude Code v2.1.329 or later there, and several conditions hide them.

**Setup.** Place the mod under `~/.claude/skills/`, move other theme mods out, start a new local session, and send a message.

**Both color modes.** Suppose `register.js` has these JavaScript lines between its `makeColors` call, which returns `theme`, and its `register` function:

```javascript
Object.assign(theme.inputs.light, { 'bg-user-message': '#d9c4a0', 'text-user-message': '#2a241d' })
Object.assign(theme.inputs.dark, { 'bg-user-message': '#4a3a2b', 'text-user-message': '#f0e7d7' })
```

Expect your own message in a tan bubble in light mode and a brown bubble in dark mode.

**Contrast.** Look at messages, headings and tool rows. Any of them whose text has under 3:1 contrast with its background is drawn in the app's own colors, with no error from `$.theme.set`. Move the two colors further apart, then repeat the check in light mode and in dark mode.

**Accessibility settings.** Turn them off on the test machine to see the full style. With higher contrast enabled in the app or the operating system, messages are unstyled. With an accessibility font such as OpenDyslexic, messages keep that font.

**Pending prompts.** Answer any permission prompt or question from Claude before judging the result, because a new style is held back while one is on screen.

**Sound.** If the theme includes `sound`, find the speaker button in the session's title bar and select it if it is crossed out. A blue icon means that sound is on. Use the adjacent menu to change the volume or switch off the background noise.